Each Monday, Shanice asks Claude to rebuild the same table of open deals from Salesforce, then scrolls through old conversations hunting for last week's layout. She is a regional sales director and wants one view that she can return to.

Artifacts in Claude Cowork provide it. Artifacts are dashboards, trackers and comparison views that stay in the sidebar between sessions, so her deal tracker is still there when she comes back. She can open it any time and ask Claude to refresh it with current data from her connectors, the links between Claude and tools such as Salesforce. Her Monday routine becomes two steps: open the tracker from the sidebar, then ask Claude to refresh it so that it shows the current deals.